A developer writing a billing dashboard for a homework-help chatbot estimates each turn's cost by applying one rate to the whole turn. The estimates go wrong on turns where the long history gets condensed.

Those turns use compaction at a token threshold on the Claude Messages API, and they contain two pieces of work: the summary of the conversation and the reply to the user. On Claude Haiku 5.5, each is priced by the size of its own prompt. This matters because Claude Haiku 5.5 uses long context prices for prompts over 100,000 tokens. A summary written from a prompt above that size falls under long context prices, while a reply whose prompt is at or below it does not. The dashboard should choose the price tier separately for the summary and for the reply.